To print captions for an online art shop's listings, a C# developer wants just the words out of Claude's reply. The call went through `client.Beta.Messages.Create`, and the response holds a list of objects where the developer expected a single string.

That list is `BetaMessage.Content`, typed in the Anthropic C# SDK as `IReadOnlyList<BetaContentBlock>`. A `BetaContentBlock` is a discriminated union, meaning a wrapper that holds exactly one of a fixed set of block kinds, and this one has 18 variants. Text is one of them; thinking, tool use and compaction are others. Each variant has a `TryPick*` method that narrows the wrapper to the concrete block type, so the code tests each block for the kinds it handles. The caption tool needs `TryPickText`, and a tool call is picked out in the same way from the response `resp`:

```csharp
foreach (BetaContentBlock block in resp.Content)
{
    if (block.TryPickToolUse(out BetaToolUseBlock? tu))
    {
        // tu is the concrete tool-use block
    }
}
```